**Q: I heard the Zoom Commerce API lets you preview an order as a separate call from creating it. Is that so, and what else is there for orders?**

That's right. The Order tag has four operations, according to the Commerce reference in the partner-built Zoom plugin in anthropics/knowledge-work-plugins. `POST /commerce/order/preview` (`createOrderPreview`) previews delta order metrics and subscriptions in an order. `POST /commerce/order` (`createOrder`) creates a subscription order for a Zoom partner. For reading, `GET /commerce/orders` (`getAllOrders`) gets all orders for a Zoom partner, and `GET /commerce/orders/{orderReferenceId}` (`getOrderDetails`) gets order details by order reference ID. The two POST paths use the singular `order`, and the two GET paths use the plural `orders`.